**How do I push a new release of a plugin my organization already has in Claude, using the API?**

Use Create Plugin Version in the Claude Plugins API: `POST /v1/organizations/plugins/{plugin_id}/versions`. It adds a version to a Plugin owned by your organization, and you supply that version by uploading its files as `multipart/form-data`. The `plugin_id` path parameter is the ID of the existing Plugin, which starts with `plugin_`.

```bash
curl https://api.anthropic.com/v1/organizations/plugins/$PLUGIN_ID/versions \
    -H 'Content-Type: multipart/form-data' \
    -H 'anthropic-version: 2026-10-21' \
    -H "Authorization: Bearer $ANTHROPIC_API_KEY" \
    -F 'files[]=@/path/to/file'
```

The key must be an Admin API key with the `write:plugins` scope. The Plugins API is open to Claude Enterprise organizations only, excluding those with HIPAA readiness enabled, and uploads work only for a Plugin in a `manual` marketplace.